**People keep saying "use a cursor" for the Compliance API Activity Feed. What is that, and can I read a timestamp out of it?**

A cursor is a value you save from one Activity Feed response and send with the next request, so reading continues from where you stopped. For new activities, page until `has_more` is `false`, persist `first_id` from the final response, and pass it unchanged as `before_id` on the next run.

Don't try to extract anything from it: cursor values are opaque strings that must not be parsed.

This pattern, cursor-driven incremental reading, fits when you want the lowest latency between an activity occurring and your pipeline ingesting it, want to skip re-reading pages you already drained, and have a durable place to keep the cursor between runs.